The team behind a legal-research chat tool wants to know whether Claude's earlier reasoning survives from turn to turn. Their dashboard counts discarded reasoning, has shown zero for a month, and the developer is ready to declare the conversation handling clean.

Zero may only mean that nothing was reported. With preserved thinking, the Claude API checks each replayed `thinking` block against the conversation that came before it, and blocks can be dropped. Drops appear in the response's `input_transformations` field, which exists only when the request carries the `thinking-binding-controls-2026-08-01` beta. Without that beta the field is missing and drops are silent, which is no evidence of a clean history.

On the Claude API, send:

```
anthropic-beta: thinking-binding-controls-2026-08-01
```

Amazon Bedrock's InvokeModel API takes the name in the body's `anthropic_beta` array. Before trusting the count, the developer should confirm that the beta name actually reaches the platform.